**When a fetched support ticket contains a snippet of code**

A help-desk tool that returns ticket text cannot control what customers typed, so the text may include an executable command. If that output is later interpreted or run as code, the result is code injection. The same exposure applies to any user-defined tool that relays external data or user input. On the Claude API this concern belongs to programmatic tool calling, which needs code execution version `code_execution_20260120` or later and hands tool results to Claude's running script as strings. Validate those results before they are used.